**Q: Our onboarding notes say everyone on Amazon Bedrock has to export `CLAUDE_CODE_ENABLE_AUTO_MODE=1` to get auto mode in Claude Code. Is that still required?**

No, those notes are out of date. Setting the variable to `1` was necessary in Claude Code v2.1.158 through v2.1.206 to make auto mode available on providers such as Bedrock. Today auto mode is available by default on every provider, which includes Amazon Bedrock, Google Cloud's Agent Platform, Microsoft Foundry, and signed-in Claude apps gateway sessions. Claude Code still accepts `CLAUDE_CODE_ENABLE_AUTO_MODE` for compatibility with older releases, but the variable does nothing now. You can drop it from your setup unless someone on the team still runs a version in that v2.1.158 to v2.1.206 range.